**Our contracts have been amended several times. If each file is read on its own, how does Contract Reasoning avoid reporting an old term as the current one?**

Use the `--groups` option of `sweep.mjs`. In the Claude for Healthcare plugin's Contract Reasoning skill, the sweep runs one toolless `claude -p` extraction per document, but `--groups` switches it to one extraction per amendment family, meaning a base contract together with its amendments. With the family in a single extraction call, supersession, where a later term replaces an earlier one, is resolved at the point where the amendment chain is visible. The skill's README draws the lesson from its own measurements that "chain resolution is architecture, not model."